**Q: Checking my understanding of the plugin-dev Kubernetes sample skill: feature flags go in a ConfigMap and database passwords go in a Secret, right?**

That's right. The Kubernetes Operations skill in the plugin-dev plugin's advanced plugin example (`anthropics/claude-plugins-official`) uses ConfigMaps for non-sensitive configuration, meaning environment-specific settings, application configuration files and feature flags. Secrets hold sensitive data, such as API keys and tokens, database credentials and TLS certificates.

For production, the skill advises external secret management and names Vault and AWS Secrets Manager as examples. Its other rules for secrets are never to commit them to git, to rotate them regularly and to limit access to them with RBAC.